**Unreal Wrapper Questions in the Zoom Plugin's Meeting SDK Skill**

The Zoom plugin is a Claude plugin for planning, building and debugging Zoom integrations. It lives in the `partner-built/zoom-plugin` directory of Anthropic's `knowledge-work-plugins` repository on GitHub. Its Meeting SDK skill contains a short reference file, `references/unreal.md`, titled "Meeting SDK (Unreal) Pointers". The file describes itself as a "Stable pointer for Unreal Meeting SDK wrapper questions", and it tells readers to begin at `../unreal/SKILL.md`.

A wrapper, in this setting, is the layer through which an Unreal Engine project uses the Zoom Meeting SDK. The native SDK, by contrast, is the platform SDK with its own documentation. The pointer file names three patterns of question that commonly come up about the wrapper:

1. Which methods are available in the C++ wrapper, and which in the Blueprint wrapper?
2. Why does the wrapper behave differently from what the native platform SDK docs describe?
3. How can a developer validate that a wrapper version is compatible with a given Unreal Engine version?

The second pattern is tied to the order in which the file says documentation should be consulted. The wrapper docs come first and are treated as the source of truth for how the wrapper behaves. The native Meeting SDK reference comes second, as a cross-check on base semantics, and that cross-check has a condition: it applies where the wrapper notes indicate parity, meaning that they say the wrapper matches the native SDK on that point.